`web_fetch` and `web_search` are the two web tools in the Claude Managed Agents agent toolset, and each has an `enabled` setting. That setting should be true only when the agent's job, as it has been described, needs the web. An agent with a general-purpose or open-ended job keeps both tools off, and the person it was built for should be told how to switch them on.